**Q: Full tool list for the Flexpa connector in Claude? How many are there?**

The Flexpa connector for Claude, which retrieves your own health records after you authorize access, provides 18 tools. Its Claude marketplace listing names them as follows:

```
fhir_read
find_in_record
get_allergies
get_care_team
get_claims
get_coverage
get_document_content
get_documents
get_financial_summary
get_health_summary
get_immunizations
get_labs
get_medications
get_patient
get_problems
get_procedures
get_visits
get_vitalsigns
```

Sixteen of the names begin with `get_`, and the two exceptions are `fhir_read` and `find_in_record`. FHIR, which appears in the first name, is the format of the single normalized record that Flexpa returns. One spelling detail is easy to miss: `get_vitalsigns` has no underscore between "vital" and "signs", while `get_care_team` and `get_health_summary` separate every word.